**A new signup for our Claude writing assistant doesn't qualify for ZDR. What options are left?**

You can serve them, just not with zero data retention (ZDR). A writing assistant that takes requests in people's own words and produces almost anything they ask for is a promptable offering. Each of its end customers (your own customers) has to be eligible for ZDR when you first serve them with it, and the same goes for Enterprise Frontier Safeguards (EFS).

End customers who aren't eligible can use the offering with standard data retention and human review. Those terms are described in the Covered models article at https://support.claude.com/en/articles/15425695-covered-models.